To add a connector, an application that Claude can reach, and to choose which groups receive it, a Claude Enterprise administrator works in the same place that holds groups and their role assignments. An organization may also want to provision access centrally through its identity provider rather than wait for members to connect their own accounts (the member gate). That is enterprise-managed authorization (EMA), limited to connectors whose provider supports it, and it is stood up in that same place: Organization settings.